The first customer of a tool-rental platform has asked to connect its Claude agents, and the account manager wants to know whether the paperwork repeats for every new agent.

With workload authorization grants in Claude Managed Agents (beta, by request), trust is set up once per customer. A grant is a short-lived JWT identifying an agent and its organization. The platform takes four steps:

1. Tell the customer which scopes to request. Where customers can have several accounts, give each account an identifier, such as `acme-prod`, to set as `aud_tenant`.
2. Obtain the customer's issuer URL through a channel that confirms their identity, and check that it starts with `https://identity.anthropic.com/issuers/`.
3. Store the full URL with the customer's account or accounts.
4. Let the customer decide what their agents may do, with one policy for all agents or narrowed by workspace or agent ID.